A mobile puzzle game hands out a daily reward drop that an agent prepares while players sleep. Two drops in one night would flood the in-game economy, and a night without one would break player streaks. The draft schedule says 1:30 AM New York time.

That slot is risky for a scheduled deployment in Claude Managed Agents (beta), because cron schedules match literal wall-clock time. Local times that occur twice on a fall-back day fire twice, and local times that don't exist on a spring-forward day, such as 2 AM, are not triggered.

When missed or duplicate executions are unacceptable, there are two fixes: use UTC, or schedule outside the 1–3 AM local window. The game can keep New York time and move to 4 AM, shown here in Python:

```python
schedule={
    "type": "cron",
    "expression": "0 4 * * *",
    "timezone": "America/New_York",
}
```